`read`, `write` and `edit` are the file-handling tools of `agent_toolset_20260401`, the prebuilt toolset in Claude Managed Agents. With `read`, an agent opens a file from the local filesystem, and the supported kinds include text, images, PDFs and Jupyter notebooks. `write` puts a file on the local filesystem. `edit` alters a file by performing string replacement in it.